The Figma MCP server, offered in the Claude marketplace as the Figma connector, can retrieve code resources from two kinds of file: Figma Design files and Figma Make files. Its marketplace listing pairs this ability with a goal, inviting users to retrieve those resources and "turn your ideas into production apps." That production-app framing is the listing's own description of what the retrieval is for.